"Meeting Links vs Embedding (REST `join_url` vs Meeting SDK)" is a use-case guide in the Zoom plugin for Claude, a partner-built plugin kept in Anthropic's knowledge-work-plugins repository on GitHub. It covers the choice between handing a user a Zoom meeting link and embedding a meeting in an application. The guide calls the topic a "high-frequency confusion cluster" and quotes three requests that belong to it: "Generate Zoom Meeting URLs server-side", "Join meeting via API" and "Can I use the `join_url` inside Meeting SDK?"